Two copies of the same report can give different results with Claude API citations. One copy has extractable text, so the API pulls the text out, splits it into sentences, and returns citations with 1-indexed page numbers. The other copy is a scan, made of page images with no extractable text, and it can't be cited because images aren't citable by Claude. Both files use the PDF document type, and extractable text is what separates the working case from the one that fails.